**`DefaultHttpxClient(auth=...)` for sending `X-Api-Key` in Python**

`DefaultHttpxClient` accepts an `auth` function that runs on every request the client sends, retries included. In the Anthropic Python SDK 2.0.0, which uses Claude API version `2026-10-21` and sends the key as `Authorization: Bearer`, such a function moves the key back for a proxy or gateway that reads `X-Api-Key`. `AsyncAnthropic` takes the same function as `http_client=DefaultAsyncHttpxClient(auth=send_x_api_key)`.

```python
import httpx2
from anthropic import Anthropic, DefaultHttpxClient


def send_x_api_key(request: httpx2.Request) -> httpx2.Request:
    if request.headers.get("Authorization") == f"Bearer {api_key}":
        del request.headers["Authorization"]
        request.headers["X-Api-Key"] = api_key
    return request


client = Anthropic(api_key=api_key, http_client=DefaultHttpxClient(auth=send_x_api_key))
```